If you wrote some skills or hooks, packaged them as a plugin for Claude Code, and now want colleagues or strangers to use them, nobody else has the files yet: a locally built plugin lives only on its author's computer. The audience decides the method. For a handful of people, hand over the plugin yourself. For a team that should receive your updates, run your own marketplace and list it there. To let people add it on claude.ai and in Cowork, the route is a submission to Anthropic's directory, which involves review.